**Questions administrators ask about `read_only: true`**

A Bundle in Claude Tag holds credentials: secrets that Claude Tag applies to Claude's matching requests. The Claude Tag API (beta, available to Claude Enterprise organizations only) returns a Boolean `read_only` field on each one.

*Can my script still see a credential marked this way?*
Yes. `GET /credentials` and `GET /credentials/{credential_id}`, under `https://api.anthropic.com/v1/organizations/claude_tag/bundles/{bundle_id}`, can read it. What fails is `POST /credentials/{credential_id}` (update) or `DELETE /credentials/{credential_id}`, each of which returns `400` with `credential_read_only`. A person has to edit or remove the credential in claude.ai.

*Does it mean Claude can only read data with that credential?*
No. The flag is about the Claude Tag API's own ability to modify the credential. It says nothing about what Claude can do when the credential is used.

*Why is our AWS credential flagged?*
The API can add four types: `bearer`, `basic`, `gcp_service_account_key` and `oauth2_jwt_bearer`. Any other `auth.type` makes the credential read-only, and `aws_sigv4` is one such type. `oauth2_authorization_code` is another.

*Ours is a plain `bearer` credential. Why is it flagged anyway?*
A supported type isn't enough. A credential is also read-only while Claude can't use it, either because it's waiting for approval or because it isn't enabled in claude.ai. A setting that the API doesn't have is a further cause. Open the credential in claude.ai to see its state.